A computer science instructor hands students a starter command that launches Claude Code with `--plugin-dir` and a sample plugin whose manifest says `"name": "hello-plugin"`. One student wants it off for an exercise but can't work out what to call it in settings, since it didn't come from any marketplace.

For a `--plugin-dir` plugin, Claude Code forms the id from the manifest name followed by `@inline`. The sample plugin's id is therefore `hello-plugin@inline`. The student sets that id to `false` under `enabledPlugins`, and any settings file will do:

```json
{
  "enabledPlugins": {"hello-plugin@inline": false}
}
```

The plugin then stays off even when the starter command still passes the flag. For a different plugin, the student swaps in that plugin's manifest name and keeps the `@inline` suffix.